**How does the Operations plugin's compliance skill break the tracking work into parts?**

The compliance-tracking skill in Anthropic's anthropics/knowledge-work-plugins repository splits it into four components: control inventory, audit calendar, evidence management and gap analysis. The control inventory links controls to framework requirements and records their owners. The audit calendar keeps dates and deadlines. Evidence management covers what evidence each control needs, where it is stored and when it was last gathered. Gap analysis sets the requirements against the current state and leads to a prioritized remediation plan.